Genealogy hobbyists use a family-history assistant in two ways. Some paste the address of an archive page they already found, and others ask it to go looking for a surname. The developer wants to know whether the two cost the same.

On the Claude API they don't. Looking things up is the job of the web search tool, which costs $10 USD per 1,000 searches on top of standard token costs for the search-generated content. Reading a known page suits the web fetch tool, which has no additional charge: the developer pays only standard token costs for fetched content that becomes part of the conversation context.

In a month with 3,000 searches and 3,000 fetches, the usage fee is $30, and all of it comes from search. Tokens are billed for both tools.